**Recipe app here! I'd love each citation from Claude to point at a whole numbered step, never half of one. Can I control that?**

Yes, with a custom content document, one of the three document types that the Claude API citations feature accepts. You supply the document as a list of content blocks, and each text block counts as one chunk, meaning the smallest unit that Claude can cite. The API does no further chunking on those blocks. Put each recipe step in its own text block, and a step of three sentences stays a single citable unit. Plain text and PDF documents behave differently: the API chunks those into sentences automatically, so a multi-sentence step would be divided.